**A sandbox Dockerfile for Managed Agents, read line by line**

Self-hosted Claude Managed Agents (beta) can give every session a new container. In the spawn-script setup, a script on your host starts that container from an image like this one, which packages the `ant` CLI.

```dockerfile
FROM your-base-image
ARG ANT_VERSION=2.24.0
ARG TARGETARCH
RUN ARCH=$([ "$TARGETARCH" = "arm64" ] && echo arm64 || echo amd64) && \
    curl -fsSL "https://github.com/anthropics/anthropic-cli/releases/download/v${ANT_VERSION}/ant_${ANT_VERSION}_linux_${ARCH}.tar.gz" \
    | tar -xz -C /usr/local/bin ant
WORKDIR /workspace
VOLUME /workspace
ENTRYPOINT ["ant", "beta:worker", "run"]
```

**`FROM`.** The base image has to supply `/bin/bash`. The `jq` tool that the spawn script uses to parse JSON is a requirement of the poller host, where that script executes.

**`ARG` and `RUN`.** `ANT_VERSION` defaults to 2.24.0. The shell test picks the `arm64` archive when `TARGETARCH` equals `arm64`, and any other value falls through to `amd64`. The build calls `curl` for one purpose, fetching the release archive, and `tar` unpacks the `ant` binary into `/usr/local/bin`.

**`WORKDIR` and `VOLUME`.** Anthropic's example script launches the container with `docker run --rm`, creates a folder first with `mkdir -p "/host/outputs/$ANTHROPIC_SESSION_ID"`, and attaches it with `-v "/host/outputs/$ANTHROPIC_SESSION_ID":/workspace`. Deliverables can then be collected after the container exits. The folder also ends up holding intermediate files and the downloaded `skills/` tree, and `/host/outputs` can be replaced by any host directory.

**`ENTRYPOINT`.** The subcommand is `run`, not `poll`. On startup, `ant beta:worker run` takes its session details from environment variables, serves that single session, and exits. Claiming work belongs to `ant beta:worker poll --on-work`, which stays on the host.